**MCP server startup in Claude Code plugins**

The mcp-integration skill, part of the plugin-dev plugin in the GitHub repository anthropics/claude-plugins-official, describes how a Claude Code plugin's Model Context Protocol (MCP) servers start. The servers start automatically when the plugin is enabled, and the connection is established before the first tool use. Configuration is the exception to this automatic behavior: Claude Code must be restarted before changes to a plugin's MCP configuration take effect.